**How can I tell whether a new Managed Agents prompt made my agent worse?**

Run one labelled test set through both agent versions, with each session pinned to an exact version, and compare the results. The Claude Cookbook Managed Agents prompt versioning tutorial (April 7, 2026) does this in Python for a ticket-triage agent. Its `score` helper sends every ticket to a pinned version and returns correct and total counts per team:

```python
v1_scores = score(version=1)
v2_scores = score(version=agent.version)
for team in sorted(v1_scores):
    c1, n1 = v1_scores[team]
    c2, n2 = v2_scores[team]
    flag = " <-- regressed" if c2 < c1 else ""
    print(team)
    print(f" v1: {c1}/{n1}")
    print(f" v2: {c2}/{n2}{flag}")
```

A team gets flagged when its correct count under v2 falls below its v1 count. Pinning matters here, since a bare agent ID runs the latest version.